# Decision guide: where to keep a Claude Code dynamic workflow

A dynamic workflow is a JavaScript script that orchestrates many subagents in Claude Code. Choose its home according to who needs to run it.

**Only you, in any project.** Save it to `~/.claude/workflows/`. Nobody else sees it. With `CLAUDE_CONFIG_DIR` set, the location is the `workflows/` directory beneath that path.

**Everyone working in one repository.** Save it to the project's `.claude/workflows/`, which is shared with whoever clones the repo. A project workflow takes priority over a personal one of the same name.

**One package in a monorepo.** Keep it beside the package. A project save goes to the nearest `.claude/workflows/` that already exists between your working directory and the repository root, falling back to the root when there is none yet. Claude Code loads workflows from every such directory along that path, and for a duplicated name it runs the one nearest the working directory.

**Several teams or repositories.** Ship it in a plugin. Put the script in a `workflows/` directory at the plugin root, or name another location in the `workflows` manifest field. The command carries the plugin name as a namespace: a script with `meta.name` of `release-audit` in the `acme-tools` plugin runs as `/acme-tools:release-audit`.

**The same job with different inputs.** One saved script is enough, and you don't edit it for each run. It receives input through the `args` parameter and reads a global called `args`, which can hold a research question, target paths, or a configuration object:

```text
/triage-issues [1024, 1025, 1030]
```

Here `args` is a JSON array, so array methods work on it. Without input, `args` is `undefined`.